Registering an identity provider and creating a service account leaves one link missing in Claude Platform's Workload Identity Federation (WIF): something has to say which of the provider's JWTs may act as that account. For example, a GitHub Actions JWT from the main branch might be allowed to mint tokens that act as a deploy service account. The resource that binds issuer to service account and holds the match conditions is the federation rule, whose ID starts with `fdrl_`.